People who want to discover, query, run and manage their dbt projects from inside Claude can do so through a plugin in the Claude marketplace. That plugin is named simply dbt, and it carries the tagline "Explore, query, and build with dbt projects." Its marketplace page sits at claude.com/marketplace/plugins/dbt.